**Signing in before the first publish**

Noor's bird-sighting server for the Model Context Protocol (MCP) is on npm and its metadata file is ready. She now has to prove who she is before listing it, and she already has a GitHub account.

The MCP Registry (currently in preview) supports multiple authentication methods, and GitHub-based authentication suits her. She starts it with the official `mcp-publisher` CLI:

```bash
mcp-publisher login github
```

The terminal prints instructions and waits:

```text
To authenticate, please:
1. Go to: https://github.com/login/device
2. Enter code: ABCD-1234
3. Authorize this application
Waiting for authorization...
```

She visits `https://github.com/login/device`, enters the code shown in her own terminal (`ABCD-1234` is an example), and authorizes the application. Back in the terminal she should see "Successfully authenticated!" and "✓ Successfully logged in". With GitHub authentication, her server's name must start with `io.github.your-username/`, using her actual username.